**Can I cancel a fallback credit token I've decided not to use, or look up what Anthropic has stored for it?**

Neither is possible. The Claude API offers no endpoint that revokes a fallback credit token and none that reads one. Fallback credit is the beta feature that lets a refused request be retried on another model without paying to cache the conversation twice, and outside message threads its token is stateless: the API stores nothing about it. An unused token expires 5 minutes after the refusal.

Token counting is no workaround for inspecting it, since token counting rejects the `fallback_credit_token` field. If you count tokens on a retry body before sending it, take that field out first.